Adding more hostnames to an environment will not clear a message such as `Requests sent from a sandbox with restricted network access are not allowed to use this endpoint.` In the Claude Managed Agents beta, a 400 or 403 of this kind reaches code in a `limited` cloud sandbox even when its key is valid, and it originates in the Claude API. Moving the call out of the sandbox resolves it. The setting that does not help is `allowed_hosts`, written `AllowedHosts` in C# and Go and `allowedHosts` in Java and PHP.